**New to the Zoom plugin for Claude. My project might touch a few Zoom products and I don't know which skill handles that. What is the `general` skill for?**

The `general` skill is the plugin's routing hub for cross-product intent selection. When a request could involve more than one Zoom product, `general` is where the intent gets matched to the right product path. The skill's preflight runbook, `skills/general/RUNBOOK.md` in the Zoom plugin in Anthropic's knowledge-work-plugins repository, opens its checks with this role under the step "Confirm Integration Surface." That step also says to confirm that each use-case links to the correct product skill chain, meaning the sequence of product skills the use-case leads into.